**Which inputs do I use to configure Claude Code Action?**

Configuration of Claude Code Action goes through two unified inputs, `prompt` and `claude_args`. The README of the anthropics/claude-code-action repository lists them under "Simplified Configuration" and describes them as providing "clean, powerful configuration aligned with Claude Code SDK". So the names to learn are `prompt` and `claude_args`, and their design is aligned with the Claude Code SDK. For input parameters and workflow configuration in more detail, the repository has a Usage Guide.